**Q: What sources can Rippit pull data from?**

Claude has four ways to bring data into Rippit, the data platform plugin on the Claude marketplace. The first is pre-built integrations. Gong, Salesforce, Zendesk, Intercom and Snowflake are the ones Rippit's listing names, and it adds "and more," so those five are examples and not the whole set. The second way is CSVs and other files. The third is Rippit's bulk ingest API, through which data can be sent to the platform. The fourth is targeted web content, which comes in through Exa. Business tools, files, data sent by API and web content are therefore all possible inputs.